**Troubleshooting failed calls to the Claude Enterprise Admin API spend limit endpoints**

These entries apply to the public beta Claude Enterprise Admin API, which serves Enterprise plans with usage credits enabled at `https://api.anthropic.com`. Every failure returns a body of this shape, and `error.type` depends on the status:

```
{"type": "error", "error": {"type": "<error_type>", "message": "..."}, "request_id": "req_..."}
```

**401 `authentication_error`.** The `x-api-key` header is absent. Your Admin API key belongs in that header on each request.

**403 `permission_error`.** The key lacks the scope (permission) the call requires. GET calls need `read:spend_limits`; POST and DELETE calls need `write:spend_limits`.

**404 `not_found_error`.** Either the resource doesn't exist, or the key itself is unknown, expired or revoked. If a valid path suddenly returns 404, check the key.

**400 `invalid_request_error`.** Causes include invalid input, an unsupported parameter value, an unmet precondition or a mismatched page cursor. The message "cursor does not match current query parameters" appears on the two paginated lists, `GET /v1/organizations/spend_limits/effective` and `GET /v1/organizations/spend_limit_increase_requests`, when `user_ids[]`, `status[]` or `actor_ids[]` changed and an old cursor was reused. Begin again at page one: take up to `limit` rows, pass `next_page` untouched as `page`, and continue until `next_page` is null. Do not parse, alter or construct the cursor.

**429 `rate_limit_error`.** The organization went over 60 requests per minute. That allowance is shared by all eight spend limit and increase request endpoints, so another job may be consuming it.

**500 `api_error`.** An internal error occurred.

When you contact support about any of these, quote `request_id`, which every error body contains. Keep the key out of anything public and out of source control.